# How to Find Existing Code Before Implementing the MCP Skills Extension

SEP-2640, the Model Context Protocol (MCP) Skills Extension (created 2026-04-23, status Final), lets a server publish Agent Skills, which are directories of workflow instructions built around a `SKILL.md` file, as MCP resources. The SEP names implementations for each role. It is a historical record, so the list reflects the design as accepted and later changes are not shown in it.

**1. Start from the SDK for your language.** Three official MCP SDKs have reference implementations: Go in go-sdk#1238, Python in python-sdk#3485, and C# in csharp-sdk#1856.

**2. If you are building a host, study the host prototypes.** A host is the application that loads skills for the model. The prototypes read `skill://` resources and present those skills next to skills from the local filesystem. Three have linked pull requests:

- gemini-cli: olaservo/gemini-cli#1
- fast-agent: evalstate/fast-agent#815
- codex: olaservo/codex#1

Claude Code is the fourth host named, but there is no pull request to read. The SEP described that work as prototyped internally at Anthropic and not yet public.

**3. If you are building a server, read the server prototype.** The SEP points to one: the GitHub MCP Server, in github/github-mcp-server#3046.

**4. Look at the conformance tests.** Pull request conformance#330 contains scenarios for clients as well as servers, so it is relevant to either role. It also carries `sep-2640.yaml`, the SEP traceability file.

The host and server entries are labeled prototypes, separately from the SDK implementations.